**I've always capped my images at 1568 pixels for the Claude API. That's the limit for every model, right?**

That is the limit only for the standard resolution tier. Each Claude model has an image budget with two parts: a maximum side length and a maximum number of visual tokens, where one visual token is a 28×28-pixel patch.

On the standard tier, no side may exceed 1568 pixels and an image may cost at most 1568 visual tokens. High-resolution-tier models, such as claude-fable-5 and claude-sonnet-5, allow 2576 pixels per side and 4784 visual tokens.

If you send images to claude-fable-5 or claude-sonnet-5, a 1568-pixel cap is lower than what the model accepts. Both parts of the budget apply, and an image over either one is automatically scaled down before Claude sees it.